**Reference sheet: the tools of the Solve Intelligence plugin for Claude**

The Claude marketplace carries a plugin called Solve Intelligence, introduced with the line "Search, draft, and chart patents". Adding it links Claude to Solve Intelligence, and patent workflows can then be done directly in Claude. Its marketplace listing gives nine tools by name. The names fall into two groups: four that end in a phrase about patent law and standards, and five that do not.

**Group 1: named for patent law and standards (four tools)**

- `list_patent_law_and_standards`
- `read_patent_law_and_standard`
- `search_patent_law_and_standards`
- `grep_patent_law_and_standards`

These four names differ mainly in their opening verb: list, read, search and grep. One spelling detail separates them further. The read tool ends in the singular, `standard`, while the list, search and grep tools end in the plural, `standards`.

**Group 2: the remaining tools (five tools)**

- `search_patents`
- `get_patent_content`
- `search_npl`
- `lookup_patent_search_entities`
- `get_patent_search_guidance`

**Comparing the nine by opening verb**

Three tool names begin with `search`: `search_patents`, `search_npl` and `search_patent_law_and_standards`. Two begin with `get`: `get_patent_content` and `get_patent_search_guidance`. The verbs `lookup`, `list`, `read` and `grep` each open exactly one name. Only `search_npl` lacks the word "patent" in its name.

The grouping above is drawn from the names alone. The Solve Intelligence listing presents the nine tools as a single list, beginning with `search_patents` and ending with `get_patent_search_guidance`.